**Classifier answers on a fork's pull request in Claude Approvals**

Claude Approvals, which reports through a GitHub check who still has to approve a pull request, can use classifiers in its policy. Code Review is one, and a repository can define custom ones such as `repo/change_risk`. On a pull request from a fork, Approvals counts no classifier's answer until a maintainer, meaning someone with write access, vouches for a commit. Code Review gets no exception from this requirement. To rerun a single classifier on a fork's pull request, vouch for the latest commit first.